**Reviewing our roadmap. Can a minor feature release really change a Claude product's classification?**

It can. Claude Platform classifies an offering as promptable or non-promptable by what end customers can do, so a small product decision can move a non-promptable product to promptable. Four changes have that effect:

- A meeting recap opens a chat through which end customers can get open-ended output.
- A support assistant that was limited to your help content starts writing code or essays on request.
- A shopping assistant shows Claude's unrestricted replies next to its catalog listings.
- A summarizer follows instructions that an end customer placed inside the file being summarized.

Check each roadmap item against what it newly lets an end customer do.